Intuit Developer is a plugin listed in the Claude marketplace on claude.com, where it can be added to Claude. Its listing sums up its job in one line: "Build and test integrations with Intuit APIs." According to that listing, the plugin helps developers set up an Intuit API integration while working from an AI-enabled development environment.